Months ago, an operations analyst on a Team plan saved a prompt in her browser extension and set it to run every Friday to collect figures from a dashboard. She has heard that scheduling now happens elsewhere and worries that her Friday run will stop.

Her saved prompt is a shortcut in Claude in Chrome. On Team and Enterprise plans, shortcuts that were already scheduled in the extension keep running, so she doesn't need to rebuild it. On those two plans, the classic side panel, which is the older panel that does not run as a Claude Cowork session, can also still schedule new shortcuts.

Without the classic panel, she would schedule new work with scheduled tasks in Claude. A task that needs Chrome is set up in Claude Desktop with "Require this computer" turned on.